Networks that block `api.anthropic.com` gained a way to keep Claude Desktop updated in third-party (3P) deployments on 2026-08-06, with v1.26832.0. The app can take its update feed from `releases.claude.com`, which has no model API and handles nothing but the desktop update check. Installers are a separate matter: their download host remains `downloads.claude.ai`. The setting that switches the feed is `updateViaUpdatesHost`, which must be changed to `true` from its default, `false`.